The Code with Claude session "I built an entire music tech company with Claude", about a zero-employee music tech company in Estonia, closes its description by citing a prize. The wording is "Hackathon Creative Exploration prize." A hackathon is a time-limited building event, and Creative Exploration is the name given for the award. The description does not identify the hackathon or state a date for the prize.